**BLEU scores for Claude legal summaries**

BLEU is a metric that was originally developed for machine translation and can be adapted to summarization tasks, including legal summarization with the Claude API. It measures the precision of n-gram matches (matching short sequences of words) between a generated summary and reference summaries. When the BLEU score is higher, the generated summary contains phrases and terminology similar to those in the reference. BLEU is oriented toward precision, whereas the ROUGE metric focuses primarily on recall.